**Which skills come with Ory's plugin for Claude Code?**

The Claude marketplace listing for the Ory Agent Plugin names six skills:

- ory-auth-setup, which sets up a complete authentication system using Ory Network
- ory-build-agent, for building an AI agent that authenticates the user and authorizes tool calls
- ory-build-integration, which wires an Ory Network integration into an application
- ory-contribute-integration, which authors a new integration for the public ory/integrates repository
- ory-e2b-sandbox, which scaffolds an E2B sandbox template
- ory-local-dev, which runs a local Ory stack

Every one of the six listed skill names begins with the ory- prefix.